**Q: I'm new to connecting apps to Claude. How do I set one up, and can I keep my favorites somewhere handy?**

Start by connecting the tool from Claude's directory. After that, you can open it from your chat or pin it to your sidebar. Pinning came with the interactive connector update that Anthropic announced on November 10, 2026, and it is meant for the tools you use most. You can arrange pinned tools alongside your artifacts, and you reach them with one click from the sidebar and the + menu.